**Homepage: where a Linked billing app's domain comes from**

The homepage of a Linked billing app determines the app's domain. Take the homepage's hostname and drop a leading `www.` if there is one: `https://www.example.com` yields `example.com`. Redirect URIs on three hosts are treated as local and are exempt from being on that domain: `localhost`, `127.0.0.1`, and `[::1]`. Linked billing is offered through Claude Platform OAuth, which is a beta service.